**Does search in unified Claude look through everything I've done?**

*I searched for a Cowork task from before the switch and got nothing, even though my chats from the same period show up fine.*

Not everything. In the unified Claude experience, where chat and Claude Cowork share a single conversation, search covers your chats and your new conversations. Older Cowork tasks aren't included, which is why your chats appear in the results and that task doesn't. An empty search result doesn't mean the task is gone. You can still find older Cowork tasks by name in **Recents** at claude.ai/chats, or in **Library** if your account has the new look.